**Q: Are commands that Claude runs in the Terminal panel of the Code tab sandboxed? And why can it only read the panel on my Mac?**

They are not sandboxed: those commands run as the user, outside of Claude's sandbox. In Claude for Government the ability comes from the **Terminal panel tools** setting, which is on by default and applies to Claude Desktop. The read-only behavior is a built-in limit. On macOS and Linux, Claude Desktop 4.23118.0 or later lets Claude only read the panel in local sessions wherever **Allowed network hosts** or **Allowed workspace folders** restricts access. Turning off the **Shell commands** setting switches these tools off too.